**Q: I thought the Compliance API Activity Feed logged sign-outs for every member. Some people's sign-outs stopped appearing in mid-November 2026. Why?**

The behavior changed on November 13, 2026. The Activity Feed now records activities that belong to a member's account only when the member's email address is on a domain that your parent organization has verified. These activities include sign-outs, account deletions, and sign-ins by email link or social login. Check whether the missing members use addresses on unverified domains.

Two things are unaffected. Activities recorded before the change stay in the feed, and SSO sign-ins are recorded as before.